# From Interest Group to Final Extension: Skills Over MCP in 2026

The effort to carry agent skills (structured instructions for agent workflows) over the Model Context Protocol (MCP) went from a new Interest Group to a Final proposal in under eight months of 2026.

It began on 2026-02-01, when the Skills Over MCP group was formed as an Interest Group. Its experimental repository was created on the same date. MCP had not yet established a process for group charters, so the README of the `experimental-ext-skills` repository served as the group's de facto charter.

SEP-2149, a proposal in MCP's SEP process, later established the charter process. On 2026-04-14 the group's initial charter was formalized from that README. Two days afterward, on 2026-04-16, the group was converted from an Interest Group to a Working Group.

Two technical milestones followed in September. The Skills conformance scenarios, which SDK and host implementations are expected to pass where they apply, were merged on September 11, 2026, through pull request 330 of the `modelcontextprotocol/conformance` repository. On September 13, 2026, SEP-2640, the Skills Extension proposal, was merged, and its status is Final. The conformance scenarios therefore landed two days before the proposal itself.

| Date | Event |
| - | - |
| 2026-02-01 | Interest Group formed and experimental repository created |
| 2026-04-14 | Initial charter formalized |
| 2026-04-16 | Converted to a Working Group |
| 2026-09-11 | Skills conformance scenarios merged |
| 2026-09-13 | SEP-2640 merged (Final) |